# How to connect Remote Control automatically in Claude Code

To connect Remote Control during a Claude Code session, you run the `/remote-control` command. The Boolean setting `remoteControlAtStartup` removes that step by connecting Remote Control as each interactive session starts.

**1. Turn auto-connect on.** Open `/config` and enable the row labeled **Enable Remote Control for all sessions**, or add the key to your user settings in `~/.claude/settings.json`:

```json
{
  "remoteControlAtStartup": true
}
```

**2. Check where the key lives.** Any settings file can hold it, but the location changes what `true` does. Claude Code disregards a `true` found in project settings (`.claude/settings.json`) or local settings (`.claude/settings.local.json`). A repository is able to switch auto-connect off for its checkout and unable to switch it on.

**3. Turn it off when you prefer to connect by hand.** With `false`, Claude Code waits until you run `/remote-control`:

```json
{
  "remoteControlAtStartup": false
}
```

Leaving the key unset is a third state, distinct from `false`: Claude Code then applies its auto-connect default.

**4. Make a one-time exception.** Starting Claude Code with the `--remote-control` flag turns Remote Control on for that single session, even when `remoteControlAtStartup` is `false`. The flag is refused, along with auto-start, when the separate `disableRemoteControl` setting is `true`.

**5. Look for leftovers from older versions.** Claude Code still reads a `remoteControlAtStartup` value that an older version saved in `~/.claude.json`, so check that file if the behavior doesn't match your settings files.